**Q: I keep seeing the phrase "Claude-powered artifact." What makes one an AI app and not just some code Claude wrote?**

The difference is that the artifact talks to Claude. As Anthropic announced in its July 25, 2025 article "Build and share AI-powered apps with Claude," Claude can create artifacts in the Claude app that interact with Claude through an API, and that connection turns them into AI-powered apps. Anthropic describes these as apps "where the economics actually work for sharing." The phrase refers to how usage is charged: each person who uses the app has their API usage counted against their own subscription, and the creator pays nothing for it.